A beekeeping advisor on the Claude API has stopped reading from its prompt cache, and the developer is about to write a logger that saves every request body for comparison. Cache diagnostics is the first tool to try, and it needs no payload logging.

Include a `diagnostics` object on every request. The first request has no predecessor:

```json
{ "diagnostics": { "previous_message_id": null } }
```

On each later request, set `previous_message_id` to the `id` of the previous response. The response then carries its own `diagnostics` object, which names where the two requests diverged. That location points to the cache-breaker, the change that spoiled the reusable prefix.

Cache diagnostics is available only on some platforms, so confirm support for the one the advisor is deployed on. On the other platforms, the fallback method is to diff the request payloads.